**Our Claude traffic runs through Vertex. Do I estimate savings for every cost technique and sort out availability at implementation time?**

Reverse that order: confirm platform support first, then size. A feature available on Anthropic's first-party (1P) Claude API is not guaranteed to carry over to Vertex, and the same caution applies to Bedrock, Foundry, Claude Platform on AWS, and Claude Models on Google Cloud (Anthropic managed). Per-platform availability also changes across releases, so look it up for your platform instead of assuming. A lever that can't ship where you run isn't worth ranking. Leave it out of the ranked shortlist and record it under "skipped", together with the availability reason.